List Spend Limit Increase Requests and Get Spend Limit Increase Request are two read endpoints of the Claude platform's organization API. The first lists spend limit increase requests, most recent first. The second retrieves one request, identified by the `spend_limit_increase_request_id` in its path.

```
GET /v1/organizations/spend_limit_increase_requests
GET /v1/organizations/spend_limit_increase_requests/{spend_limit_increase_request_id}
```